An agency's Claude for Government deployment can contain several organizations, which are workspaces that each hold a set of users and seats. The people who create and oversee those workspaces are tenant administrators. When one of them wants the full list of organizations, needs to step into a single organization's admin view, has a new organization to add and get ready, or wants users' email addresses, all four jobs start on the Organizations page.